Despite its name, the role ending in `transcripts` can't read a Transcript. In Enterprise Frontier Safeguards (beta) customer-owned storage on Amazon S3, Anthropic uses this IAM role to write Transcripts under `transcripts/` in your bucket. It can list their versions and delete those versions permanently. For the bucket's KMS key, the role is granted `kms:GenerateDataKey` and `kms:Decrypt`.